`bond_price` is the tool that the `/review-fi-portfolio` command of the LSEG Financial Analytics Plugin tells Claude to call in its pricing step, passing all of the portfolio's bond identifiers. From the results, Claude is to extract each bond's clean and dirty price, yield, duration, convexity, DV01 (the change in value for a one basis point move in yield) and currency. The command then asks for four portfolio-level figures: weighted yield, weighted duration, total DV01 and total market value.